**I've always passed `user-profiles-2026-09-04` for user profiles. Can I just leave that in after upgrading the PHP library?**

You can pass it, but the response won't match the library's types. As of version 1.18.0 (2026-12-07) of the Anthropic PHP SDK (anthropic-sdk-php), sending `user-profiles-2026-09-04` or `user-profiles-2026-08-18` to the beta user profiles resource returned that older format, and the SDK's types did not describe it. The types in that release followed the newer shape: the fields of the generally available resource plus `policy_attestations`. To get responses that line up with those types, drop the old beta value, since the resource no longer sent one by default. Pass `platform-efs-attestation-2026-11-05` when you read or write `policy_attestations`.